**At turn six I added a system message saying "keep answers under three sentences." After I summarized turns one through twenty, does that rule still bind Claude?**

It no longer does. On-demand compaction (Messages API beta, header `compact-2026-09-04`) summarizes everything in the range you compact, and mid-conversation `role: "system"` messages get no exemption. Your turn-six message falls inside turns one through twenty, so it is summarized along with the user and assistant messages around it.

Once the returned `compaction` block replaces those messages, the text instruction stops applying. To keep the three-sentence limit, repeat it in a new `role: "system"` message right after your next new `user` turn, and leave that message in the history.